**I've seen hospital IT projects drag on. Surely it took Banner Health a year or more to get a working version of BannerWise?**

It was much faster than that. Banner Health's technology teams went from project approval to a functioning proof of concept of BannerWise, the health system's Claude-powered AI platform, in less than 30 days. They deployed Claude inside Banner's own AWS infrastructure so that patient data never left Banner's secure environment, which Anthropic's case study calls a critical requirement for healthcare. Banner's stack is built with Amazon Bedrock, and Chief Technology Officer Mike Reagin said this made the Anthropic models readily accessible.